**Q: How many questions per turn in the privacy-legal setup interview?**

Two or three. The cold-start-interview skill in the privacy-legal plugin (anthropics/claude-for-legal) caps Claude at 2-3 answerable prompts per turn, and subparts count toward that limit. A single question with 5 subparts is treated as 5 questions, so bundling several items under one heading does not get around the cap.

The skill gives a practical test: can the user answer without scrolling? If the questions don't fit on one screen, there are too many. It also tells Claude to prefer structured tap-through questions where possible, since those need neither scrolling nor typing.